**Reinstalling with Helm 4 after a Kustomize install**

A self-hosted Claude Managed Agents deployment that began from the Kustomize overlay in the release archive needs one extra flag when its sandbox chart is reinstalled with Helm 4. Such a reinstall happens on GKE once Agent Sandbox `v1alpha1` is gone and the environment has not yet moved to `v1beta1`. The base command is `helm install cma kubernetes/chart --namespace cma -f cma-values.yaml --wait`, and the flag to append is `--server-side=false`.